Corrupt image files crash the resize function in a photo-archive service. The exception escapes, the C# process stops reading, and the agent that asked for the thumbnail never learns that the file was bad.

A failing custom tool (application code that the agent calls) should still produce a result in Claude Managed Agents (beta). Catch the exception and send a `BetaManagedAgentsUserCustomToolResultEventParams` with `CustomToolUseID = call.ID` and `IsError = true`. The agent reads the text, so it should name the tool and the failure.

```csharp
string text;
bool failed = false;
try { text = RunCustomTool(call.Name, call.Input); }
catch (Exception ex) { (text, failed) = ($"{call.Name} failed: {ex.Message}", true); }
await client.Beta.Sessions.Events.Send(session.ID, new()
{
    Events = [new BetaManagedAgentsUserCustomToolResultEventParams
    {
        CustomToolUseID = call.ID,
        Content = [new BetaManagedAgentsTextBlock { Text = string.IsNullOrEmpty(text) ? "(no output)" : text }],
        IsError = failed,
    }],
});
```

`RunCustomTool` is the service's own runner, and `call` is the `BetaManagedAgentsAgentCustomToolUseEvent`.